A separate daily allowance of included runs, along with the indicator that displayed it, went away in Claude Desktop on 2026-06-18. The feature affected was routines in the Code tab. With version v1.14271.0, routine runs began to draw on the same regular usage limits that apply to the user, replacing the daily included-run limit and its included-runs indicator.